Claude for Word, the Microsoft Word add-in for Pro, Max, Team, and Enterprise plans, offers two ways to find information in an open document. It answers questions about the document and attaches section citations, which a user can click to jump to the referenced section. It also provides semantic navigation, which finds every provision touching a theme and is not limited to keyword search. Outputs should be verified against the user's specific requirements.